The Layers APIs of the Zoom Apps SDK are not available in every running context, the term for the Zoom client surface where a Zoom App is loaded. The partner-built Zoom plugin in Anthropic's knowledge-work-plugins repository lists them as available in `inMeeting`, `inWebinar` and `inImmersive`. In `inCamera` they are camera-only. Four contexts have no Layers APIs: `inMainClient`, `inCollaborate`, `inPhone` and `inChat`.